When a request goes to the agents, sessions or environments endpoint of the Claude Managed Agents beta, the same data handling terms cover it. HIPAA eligibility is absent for all three. Zero data retention (ZDR) eligibility is absent as well, with self-hosted Managed Agents under Legacy ZDR as the exception. A developer mapping these terms onto API paths arrives at `/v1/agents`, `/v1/sessions` and `/v1/environments`.